**Why start in the Google Cloud console when EFS settings live in the Claude Console?** *Seems like a detour. I'm already signed in to Anthropic in this browser.*

That existing session is the reason. A Claude Console link opens in whichever Anthropic organization your browser is signed in to, which may not be the one for your Google Cloud project.

For Claude Models on Google Cloud (Anthropic managed), enter this way before following any Console links:

1. Go to https://console.cloud.google.com/agent-platform/claude-platform.
2. Select your project.
3. Select **Anthropic managed**.
4. Click **Open Claude Console**.

Do this ahead of setting up Enterprise Frontier Safeguards (EFS), which is in beta and includes choices you can't undo.